**Q: Does zero data retention apply to Claude's MCP connector?**

No. The MCP connector, the beta feature that lets the Messages API connect to remote Model Context Protocol (MCP) servers through `mcp_servers`, falls outside zero data retention (ZDR) arrangements. Having such an arrangement doesn't extend it to this feature.

Data exchanged with MCP servers is kept under Anthropic's standard data retention policy. That includes the tool definitions and the results of tool executions, so both the descriptions of a server's tools and the output from calling them are retained under that policy.